**`thread_` and `resumption_` codes: where each one leads**

`thread_` and `resumption_` are two error code prefixes that a continue request can return when it resumes a paused turn on a Claude API message thread with Resumable Messages (beta). An `error_code` starting with `thread_` is handled by the message thread error table. A `resumption_` code is handled by Resumable Messages troubleshooting, as are 429 errors and 5xx errors. When handling a `thread_` error produces a newer response, treat it as the turn's next response, and switch to its token if it paused.